`otel-instrumentation` is a skill in the Honeycomb plugin, which is listed in the Claude plugin marketplace. It deals with three things: OpenTelemetry SDK setup, custom instrumentation, and sending data to Honeycomb. Its trigger phrases include "instrument my app", "add tracing", "set up OpenTelemetry" and "add custom spans".